**Handing the proxy an identity provider's hostname despite `NO_PROXY`**

A Claude apps gateway can be made to pass an `https` IdP's hostname to the proxy during sign-in even while `NO_PROXY` is set. (IdP stands for identity provider.) The behavior applies when the gateway has `oidc.use_proxy: true`. Since Claude Code 2.1.331, it is switched on with the following variable:

```
CLAUDE_GATEWAY_IDP_CONNECT_BY_HOSTNAME=1
```